No setting in `requests` or `httpx` says "stop after this much total time." A developer who polls Claude Managed Agents events over raw HTTP in Python and needs a hard deadline has to build it at the loop level. Measure how long the current request has been running, and break out of it or cancel it once it passes the allowed time. The measuring is done with `time.monotonic()`, while the cancelling can come from a watchdog thread or from `asyncio.wait_for()` placed around an async `httpx` call.